Managing a group of Claude users involves both administration and payment, and Anthropic's plan for teams centralizes the two. The company's wording from January 28, 2026 was: "Centralized admin controls and billing make it easy to manage your team." The statement describes the Claude Team plan, whose prices Anthropic lowered in that same announcement.